Static types in the Anthropic Python SDK, meaning the type information that is checked without running the program, may change incompatibly in a minor release of the `anthropic` package. The allowance has a condition: the change must affect only the static types and must not break runtime behavior. It is the first of three exceptions to the SemVer (Semantic Versioning) conventions that the SDK generally follows when numbering its releases.